**A colleague's Can manage instructions don't match my screen**

*A friend at another company told me to pick "Can manage" for Security posture in a claude.ai custom role. I see no such option. Our plan is HIPAA-ready Enterprise. Is every Enterprise organization supposed to have it?*

Not every one. **Can manage** and **Can view** are settings in the **Security posture** row of a custom role's **Admin permissions** tab, and that row is not available in organizations on a HIPAA-ready Enterprise plan.

When custom roles lack the row, just three kinds of role give access to the Security posture page: **Owner**, **Primary owner**, and a custom role with **Owner access**. All three can see the page, attest, clear attestations, and turn it off and on. The custom-role route works only for members whose role type is **Custom**.